**Q: What exact command does `review-pr-ci` use to put its review on GitHub?**

In the anthropics/claude-cookbooks repository, the final step of the `review-pr-ci` command posts the review with the GitHub CLI's `gh pr review`. The file writes the call this way:

```
gh pr review $ARGUMENTS --body "YOUR_REVIEW_BODY" --approve|--request-changes|--comment
```

`$ARGUMENTS` is the pull request number, and `YOUR_REVIEW_BODY` is a placeholder for the formatted review text. The three flags at the end are alternatives, so an actual call carries just one of them: `--approve` when there are no significant issues, `--request-changes` when critical issues must be fixed before merging, or `--comment` for suggestions and minor issues that don't block merging.